Ed Chu, CTO at BlueFlame AI, said of the company's customers: "Our clients are very sophisticated in terms of finance and analytics, but they often don't have in-house development teams." Anthropic's case study of BlueFlame, which builds with Claude, adds that these lean teams need enterprise-grade tools requiring no technical expertise when they analyze vast amounts of unstructured data, such as private equity deal rooms full of documents.